`/dev/tty` is where Claude Code reads keystrokes on macOS and Linux when `claude` is started without `-p` and stdin is piped or redirected. The interactive session still starts, and any piped text becomes the first prompt. Only when `/dev/tty` can't be opened does `Claude Code can't read the keyboard here` appear on these platforms. Its first line then names `/dev/tty` in place of the wording that Windows uses.